**`otlpEndpoint` and failed SSH checks in Claude Desktop**

`otlpEndpoint` is the Claude Desktop setting that points OpenTelemetry export at an organization's collector. With it set, the collector receives events when a sandbox check or a policy check fails in an SSH remote session, where Claude Code runs on a remote host. These events arrive under the `service.name` value `claude-desktop`. One setting suppresses them: if `otlpDesktopLogLevel` is `off`, the collector doesn't get them.